**MCP client calls a method my server doesn't have. What do I send back?**

Return the JSON-RPC `Method not found` error, whose code is `-32601`. SEP-2575, the Model Context Protocol proposal for stateless MCP created on 2025-06-18, made this a MUST for any RPC the server doesn't support. When the transport is HTTP, there is a second requirement: the response status code MUST be `404 Not Found`.

The case can come up easily in that design, because clients are allowed to invoke an RPC without first calling `server/discover` to learn what the server offers. Since SEP-2575 is a finalized historical record, check the current MCP specification for the authoritative requirement.